# Version reference: hook behavior in Claude Desktop on 3P

Hooks run at set points in a session, and several of their behaviors depend on the installed version of Claude Desktop on 3P. "Early start" below means that a new session starts while the user is still typing the first message.

| Minimum version | Behavior |
| - | - |
| 1.32352.0 | Marketplace plugin hooks run in Code sessions. |
| 1.52386.0 | Hooks run in chats. |
| 19.28495.1 | Code sessions can start early in a folder on the device that the user already trusts. |
| 19.56994.0 | Tasks can start early. |
| 20.3155.0 | Code sessions over SSH and in WSL can start early. |
| 20.10192.0 | A `PreToolUse` hook's `ask` for one of Claude's file tools in the Claude tab produces an approval prompt. |

**Local Code sessions.** Two kinds keep starting at the first message: those with the worktree option on and those run through a corporate launcher.

**SSH and WSL.** Early start needs a folder that the user already trusts. SSH also needs a host that Claude Desktop is connected to, and that host gets your inference credential even if the user never sends the message. Before 20.3155.0, these sessions start at the first message.

**Approval prompts.** The prompt shows the reason that the hook supplied. Versions before 20.10192.0 refuse the step without consulting the user. Updating doesn't change scheduled tasks: when one runs at its scheduled time, Claude Desktop still refuses the step.

A device on 20.3155.0, for example, can start an SSH session early but refuses a file step for which a hook returns `ask` in the Claude tab.